**`agent stalled on all 6 attempts` versus `agent lost its reply on all 6 attempts`**

`agent stalled on all 6 attempts` in a Claude Code dynamic workflow means every attempt went the whole stall window, the time Claude Code waits for agent output, without producing any. Lengthen the window if the work keeps the agent silent that long. `agent lost its reply on all 6 attempts` means each response stream went silent and a streaming idle watchdog ended it first. A longer stall window doesn't help there; `CLAUDE_STREAM_IDLE_TIMEOUT_MS` sets the watchdog's timeout.